Owen owns a small research organization inside his agency's Claude for Government tenant. One economist needs different model access and usage limits, and Owen assumes he must wait for IT to hook up the agency directory. He doesn't. Model access and usage limits come from each person's seat tier, and an organization owner can assign a seat tier on the Users page without SCIM, the protocol that lets an identity provider push users and groups.

SCIM becomes necessary when Owen wants things handled by group. Provisioning rules, group mappings, and group-specific settings all act on the directory groups that the identity provider pushes, so all three need SCIM. For the one economist, Owen opens the Users page and assigns the seat tier directly.